**I have one `clls_` ID. Must I page through the list to find it?**

Fetch it directly from the Claude Enterprise Compliance API:

```bash
curl --fail-with-body -sS \
  "https://api.anthropic.com/v1/compliance/apps/sessions/local/clls_01HxKpLmNoPqRsTuVwXyZaBc" \
  -H "x-api-key: $ANTHROPIC_COMPLIANCE_ACCESS_KEY" \
  -H "anthropic-version: 2026-10-21"
```

The body is the same session object the list returns, with no envelope around it and no transcript content. A malformed ID gives 400 Bad Request. A 404 Not Found is ambiguous, because one response covers four situations without saying which:

- The session is outside the organizations your key can read, including under another parent organization.
- It doesn't exist.
- Zero data retention is in effect for it.
- All of its calls have aged past retention.